**Q: Same system prompt, newer model: surely the cost per ticket stays flat or drops? Finance wants a forecast before we swap Claude Opus 4.8 for Claude Opus 5.**

Don't forecast flat. Anthropic ran a support-desk evaluation in August 2026 on 44 support tickets with deterministic grading. It used six system prompts, each adding to the same clean prompt one pattern common in prompts written for older models. Prompts written for Claude Opus 4.8 cost 36% more per ticket on Claude Opus 5 than they did on Claude Opus 4.8, and accuracy did not change. The figure is an average over those six prompts and 44 tickets, so measure your own prompt on Claude Opus 5 and audit it before committing to a number.